A bakery wholesaler's ordering agent has its supplier logins managed by a TypeScript service. A colleague rebuilds one of its calls in a low-code HTTP block, copying only the URL and the key, and asks what else the service was sending.

The service talks to Claude Managed Agents vaults, the beta store for credentials. On `client.beta.vaults.*` calls the SDK adds the beta header automatically. A hand-built request to a vault or credential endpoint must supply three things itself:

```http
GET /v1/vaults
anthropic-beta: managed-agents-2026-04-01
anthropic-version: 2026-10-21
x-api-key: <key>
```

`2026-10-21` is an example version value. The API key may instead travel as `Authorization: Bearer <key>`, which is what the SDK releases that send `2026-10-21` use. Memory store endpoints take a different beta value, `agent-memory-2026-07-22`, and sending both on a memory store request returns a 400.